"Will I get a file my cutting machine can use, or only something to print?" A woman who makes decorations for craft fairs asks this before trying any new lettering tool.

For Bubble Letter Generator, a plugin in the Claude marketplace that turns names, short phrases or the alphabet into bubble letters, the answer is both. The plugin delivers its output in three formats. One is a PDF to print. Another is a picture of a single sign. The third is an SVG, which the marketplace listing describes as being for cutting machines.

The crafter would therefore use the SVG with her machine and the PDF when she wants the letters on paper. The picture format is described as covering a single sign, so it suits a case such as one sign for her stall.